# Planning a 240,000-Case Evaluation Run with Claude's Message Batches API

Suppose an ML team has 240,000 test prompts to run against Claude Sonnet 5.6, and nobody will read the scores until tomorrow. Large-scale evaluation is a standard fit for the Message Batches API, which accepts many Messages API requests together and processes them asynchronously. The same holds for other bulk jobs with no need for immediate answers, such as content moderation or dataset analysis.

**Step 1: Confirm availability.** All active Claude models support batches, including `claude-sonnet-5-6`. The feature is stable on the Claude API, Claude Platform on AWS, and Claude Models on Google Cloud (Anthropic managed).

**Step 2: Split the work.** One Message Batch holds at most 100,000 requests or 256 MB, whichever is reached first. By count alone, 240,000 cases need three batches. If each request is about 4 KB, however, 256 MB fills up near 64,000 requests, so the size limit applies first and the run needs four batches.

**Step 3: Check `max_tokens`.** Every batched request needs a value of at least `1`. A leftover cache pre-warming request with `max_tokens: 0` returns a validation error, because the ephemeral cache entry it writes would likely expire before the follow-up request runs.

**Step 4: Estimate cost.** Batch usage costs 50 percent less than standard requests, and throughput is higher. Claude Sonnet 5.6 batch prices are $1 per million input tokens and $5 per million output tokens. At 1,000 input and 200 output tokens per case:

| Direction | Tokens | Batch cost |
| --- | --- | --- |
| Input | 240 million | $240 |
| Output | 48 million | $240 |

The run totals $480, half of the $960 that standard prices would give.